Anthropic's Support team is where users can send feedback about Claude's beta and research preview features, meaning the features offered before they become generally available. What users share helps inform Anthropic's decisions about those features. The same route serves both labels, whether the feature is an early research preview or a beta that is further along in development.